**After a restart, must my worker scan a paused Claude Managed Agents session's whole history to work out which custom tool calls are outstanding?**

There's a shorter starting point. Find the latest `session.status_idle` event, whose `stop_reason.event_ids` lists the calls to answer. Filter that list before running anything: skip a call if its thread has terminated, or if it already shows a result that you didn't send. A call that you approved before the restart still shows `ask`, so look in the session's events for your `user.tool_confirmation` and send only the `user.custom_tool_result`.

One exception matters if the agent uses async tools. In that case the latest idle event might not list a waiting call, so `stop_reason.event_ids` alone isn't a complete to-do list.